An agronomy platform asks Claude Mythos 5.2 for multi-season crop-rotation plans. The developer sized the output limit by counting the words in a typical plan, forgetting the reasoning that comes before it.

On Claude Mythos 5.2 and Claude Fable 5.2, `max_tokens` is a hard limit on total output, meaning thinking plus response text. Adaptive thinking is always on for these models, so the plan shares that limit with the thinking behind it. The effort parameter (`output_config.effort` in the Messages API) is the main control for thinking depth, which ties the two settings together.

The recommendation for both models is to set a large `max_tokens` whenever effort is `high`, `xhigh` or `max`. The developer should size the limit for reasoning and answer combined rather than for the visible plan alone.